A load-testing agent launched a traffic generator that detached and kept running on its own. The developer froze the agent, but the staging site's dashboards still show requests pouring in.

That generator is a background process, one of the things a pause can leave running on a self-hosted Claude Managed Agents server. Background processes run until the session's container or pod ends. The agent's `paused` status doesn't prove that this has happened, since a sandbox can outlast `paused`, for example when its worker lost contact with the server.

Workers that run outside a container or pod add a further risk: their background processes can keep running even after the worker itself ends.

The remedy is to stop the sandbox. The developer should check which containers or pods still run and stop the one belonging to that session.